Some tidying happens early when you deploy a Claude Enterprise MCP tunnel with Docker Compose: with the **Setup token** certificate option, an Owner revokes the setup token as soon as setup passes. The tunnel itself is different and stays in place after verification. Once your organization has no further need for it, and only then, carry out the cleanup step, which is to remove the tunnel.